The founder of a small pet-food company is tired of reports that list buzzwords without saying whether anything supports them. He wants a short list of new developments, each one explained. The `/market-trends` slash command in the research-agent demo of anthropics/claude-agent-sdk-demos has a part headed "Emerging Trends (Top 5-7)", which limits the list to five to seven items. For every trend, the prompt puts five points:

- What is it?
- Why is it happening now?
- Who is driving it?
- What's the evidence?
- Projected impact

The fourth point speaks to his complaint, since it asks what backs each trend. The others ask for a definition, the timing, the people or companies behind it, and the effect it is expected to have.